Data assembly, reporting, and status documentation used to consume senior hours that could have gone to client decisions. Roughly 70 percent of the senior time once spent on those tasks shifted to strategic and advisory work on client accounts where agents built on the Claude Agent SDK worked alongside a human review team. That result is reported in Anthropic's case study of JAKALA, the data and AI company headquartered in Milan, and it applies to accounts running JAKALA's hybrid agent model.